**Fitting a Claude Code status line to the terminal**

A custom status line script in Claude Code may need to know how much room it has before printing its output. The 2.1.153 release of May 28, 2026 addressed this by handing terminal size information to status line commands through the environment. Scripts could then size what they printed to the terminal width by reading two variables, `COLUMNS` and `LINES`.